**The `compact_20260112` edit in the tool runner**

`compact_20260112` is the `context_management` edit type that turns on server-side compaction, where the API summarises the conversation. In version 1 of the Anthropic Python SDK it is passed to `client.beta.messages.tool_runner()` along with the beta `compact-2026-01-12`, and it replaces `compaction_control={"enabled": True, "context_token_threshold": 100_000}`. Its trigger threshold cannot be below 50,000 tokens. Further options include `pause_after_compaction` and custom `instructions`.

```python
runner = client.beta.messages.tool_runner(
    ...,
    betas=["compact-2026-01-12"],
    context_management={
        "edits": [
            {"type": "compact_20260112", "trigger": {"type": "input_tokens", "value": 100_000}}
        ]
    },
)
```